**`delivery_health.traces` on beta telemetry destinations**

`delivery_health.traces` is a field on beta telemetry destinations that the Anthropic Python SDK added in version 2.20.0 (2026-12-10). It sits inside the `delivery_health` object. A later release, 2.22.0 (2026-12-16), removed deprecated fields from the beta resource and directed callers to read `last_error`, `last_error_at` and `last_success_at` under `delivery_health.traces` instead of directly under `delivery_health`.